The policy-starter skill, from the ai-governance-legal plugin in Anthropic's claude-for-legal repository, delivers its draft AI usage policy under the header "DRAFT FOR INTERNAL LEGAL REVIEW — NOT FOR DISTRIBUTION". The output also includes a sources block, a reviewer note and an adoption checklist. According to the skill, the header signals the scope of the audience and is adapted accordingly, since people outside legal, such as HR, IT or all staff, may read the document.